Paragraphs of no more than 2-3 sentences, with key phrases in bold where appropriate, are part of the scannable format set for drafted emails in Anthropic's Marketing plugin. Each message is to arrive as a complete draft that can be used as is, moving from a hook through the body to the call to action. Where relevant, it carries personalization tokens such as the product used, the company name or the first name. These are the body copy requirements of the email-sequence skill in the knowledge-work-plugins repository.